**Deciding how a new project will prove who is calling Claude**

Before a new project sends its first request to the Claude API, the team has to settle how the caller will be identified. Claude Platform gives four candidates for that decision: CLI sign-in, Workload Identity Federation, API keys, and App Attest. One project may need more than one of them. A team building an iOS app, for example, can use App Attest on physical devices through the beta Claude for Foundation Models Swift package (OS 27 betas required), but must fall back to an API key in the Simulator, which cannot perform App Attest.